Take a prompt made of a lengthy report, some instructions, a few examples and a question. Which part goes first? When the material is large or data-rich, at 20k+ tokens, the report belongs near the top, above the other three parts. Performance improves with this arrangement across all Claude models. Leading with the long-form data is one of the structuring techniques of long context prompting on the Claude API.